Does staying on the same tier preserve token headroom when switching from Claude Opus 5.5 to Claude Fable 5.2? It does not. Whatever the tier, the destination model's token limits sit below those of Claude Opus 5.5, and its traffic counts against a different limit. A team planning the cutover of a live service should compare its volume with the new numbers ahead of time by checking the separate rate limit for Claude Fable 5.2.